**Q: Our fleet runs a mix of Claude Desktop releases. On some laptops Claude reads a plugin's reference files in Code sessions, and on others it can't. Is there a version floor?**

Yes, for some plugins. When a plugin's install folder is outside `allowedWorkspaceFolders`, the list of folders that Claude works in, reading it with Claude's Read, Grep, and Glob tools requires a minimum Claude Desktop version. The minimum depends on how the plugin got there:

| How the plugin arrived | Minimum Claude Desktop version |
|---|---|
| Turned on by a Claude Code managed-settings file | 4.23118.0 |
| Turned on by a macOS configuration profile for Claude Code or an `HKLM` registry policy | 5.1231.0 |
| Installed by a user from a marketplace, where `disableSideloadFlags` is `true` | 7.37095.0 |

Compare the failing laptops' versions against the row that matches your plugin.